Writing a log parser, data engineer Fatima finds that the JSON describing each Claude Code tool call has different keys from one record to the next. She wants a fixed list to code against.

That JSON is the `tool_parameters` attribute of the `claude_code.tool_decision` OpenTelemetry event, exported when `OTEL_LOG_TOOL_DETAILS=1`. Its contents depend on the tool:

| Tool | Includes |
| - | - |
| Bash | `bash_command`, `full_command`, `timeout`, `description`, `dangerouslyDisableSandbox` |
| MCP tools | `mcp_server_name`, `mcp_tool_name` |
| Skill | `skill_name` |
| Agent, or legacy Task | `subagent_type` |

One case would break a strict parser. The desktop app's workspace bash tool also reports `tool_name` as `Bash`, yet it includes only `bash_command`, `full_command`, and `timeout`. Fatima should treat `description` and `dangerouslyDisableSandbox` as optional for `Bash` records.